**Q: Word rejected one of Claude's edits. I assume the add-in sent the whole error message to Anthropic on a metric?**

No, the metric never includes the message itself. When Word refuses an edit that Claude for M365 makes with its text or list editing tools, or refuses a suggestion from Claude, the metric counting it says which sentence or error code on a fixed list the message matches. Any other message is reported only as a message, or an error code, that isn't on the list.

Because Word translates its messages, a matched sentence also shows that they are in English. Edits that Claude makes by running a script aren't counted this way. No other metric includes this value, and neither do usage events or the traces and logs sent to Anthropic.